**Briefing: how far to rely on the entity-compliance tracker**

The entity-compliance skill, found in the corporate-legal plugin of Anthropic's anthropics/claude-for-legal repository, calculates filing deadlines for a company's entities. It sets out several conditions on the use of those dates.

*The reference dates can age.* They reflect publicly available requirements as of the skill's build date. State requirements and due dates can change, so users are warned always to confirm them with their registered agent or the relevant Secretary of State before relying on them for compliance purposes.

*The registered agent's calendar governs.* For a company that uses CT Corp, National Registered Agents or another registered agent service, the skill treats that service's compliance calendar as authoritative for the company's specific entities. The tracker's job is to organize and surface the agent's data, not to replace it.

*Results depend on the recorded footprint.* Each deadline is computed against the state or country of formation or qualification recorded for the entity. The actual footprint may differ from the plugin's `CLAUDE.md` configuration file because of undisclosed foreign qualification, dissolved entities, jurisdictional re-domestication, or international filings handled by a local agent. The output may then not apply as written and should be confirmed with the registered agent or local counsel.

*State alone does not fix the schedule.* Wherever filing regimes diverge by entity type, the skill requires the jurisdiction's reference table to be indexed by type and not just by state. It gives two examples beyond Delaware. The Statement of Information cadence differs between a California corporation and a California LLC, and the Texas franchise tax, by the skill's account, applies to corporations, LLCs and LPs with different no-tax-due thresholds.